**Worked example: moving a Python service from the Anthropic-managed to the Google-managed Google Cloud offering**

A Python service calls Claude Haiku 4.5 through Claude Models on Google Cloud (Anthropic managed), and the team wants it on Claude Models on Google Cloud (Google managed). The migration has five steps.

**1. Set up access.** The team confirms that the project can use Agent Platform and that the calling identity has the `aiplatform.endpoints.predict` permission and Google Cloud credentials.

**2. Install the package** that provides the Vertex client:

```bash
pip install -U "anthropic[vertex]"
```

**3. Replace the import and the client.** The old code reads:

```python
from anthropic import AnthropicGoogleCloud

client = AnthropicGoogleCloud()
```

The new client takes a project ID and a region, here the global endpoint:

```python
from anthropic import AnthropicVertex

project_id = "MY_PROJECT_ID"
region = "global"

client = AnthropicVertex(project_id=project_id, region=region)
```

The team substitutes its own project ID for `MY_PROJECT_ID`. Messages API calls made through the client stay unchanged, apart from model IDs and unsupported features. Any cURL script needs more work: a new URL, new headers, and a new body.

**4. Check model IDs and features.** Claude Haiku 4.5 is earlier than Claude 4.6, so the hyphen before its snapshot date becomes `@`. The ID `claude-haiku-4-5-20251001` changes to `claude-haiku-4-5@20251001`. The team also checks that the service uses nothing from the unsupported list.

**5. Run a test request**, and then run the service's own code. Before shifting production traffic, the team reads up on rate limits. Google Cloud manages limits and quotas for this offering, and its "Quotas for Anthropic Claude models" page explains how to request an increase.